A validation error comes back the moment a geology lab's agent returns its first capture from a 4K workstation. The developer assumed the service would shrink big pictures, or that some setting for screen width and height had been missed.

Neither exists for `computer_toolset_20260801`, the toolset form of Claude's computer use tool. Its entry takes no display dimensions:

```json
{"type": "computer_toolset_20260801"}
```

The Claude API also doesn't downscale images. A screenshot or zoom image in a `tool_result` that exceeds the model's limits is rejected with a validation error. Every model supporting this toolset accepts up to 2,576 pixels on the long edge and 4,784 visual tokens, so a capture 3,840 pixels wide is too large.

The fix lives in the lab's own code and has just two steps. Resize each screenshot before returning it, then scale the coordinates Claude returns back to the original screen space.